A trainer who runs software sessions for a nonprofit's staff is updating her slides. She heard that Claude's spreadsheet tool gained several capabilities when it was released broadly, and she wants an accurate list of the headline additions.

Anthropic's announcement that Claude Sheets became generally available named four features under "You can now also use":

- **Connected sheets** fill a tab from a connector, then refresh it with a click instead of exporting the data again.
- **Dynamic sheets** test scenarios in a model with sliders and trace any number back to its formula.
- **Custom visuals** put a chart that the user describes right on the grid.
- **Walkthroughs** give a step-by-step tour of a large sheet from Claude.

Claude Sheets itself is the spreadsheet with tabs and formulas that Claude builds when asked in any chat. The trainer can give each of the four features its own slide.